The skill-creator skill in Anthropic's claude-plugins-official repository includes a cleanup step for its eval viewer, the browser page where a user reviews test outputs and benchmark results. The viewer server is launched in the background with `eval-viewer/generate_review.py`, and its process ID is saved with `VIEWER_PID=$!`. When Claude is done with the server, the skill tells it to stop the process:

```bash
kill $VIEWER_PID 2>/dev/null
```